The code execution tool lets Claude run code, and that code can itself make tool calls. Under Inference hooks (Claude Enterprise only), Anthropic sends those calls to the organization's AI security server before they run, in separate tool call frames. A tool call frame is the `type: "tool_call"` request that lists calls for an allow or deny verdict. Coverage is not total: some tool calls might be left out, and a response that contains only such calls generates no tool call frame.